Rereading last week's notes on a civil rights matter, Jin sees that he recorded a conversation as a call with the client when he had actually spoken with her brother. His first impulse is to open the record and change the line.

The `/client-comms-log` skill in the legal-clinic plugin of Anthropic's claude-for-legal GitHub repository does not edit past entries. It is append-only, meaning entries are added and never altered. A wrong entry is fixed by writing a new one that references the mistaken entry and corrects it. The stated reason is that "the integrity of the log depends on not rewriting history."

Jin adds a correction:

```
/client-comms-log [case-id] --add
```

In it he points to the earlier entry and gives the client-side participant in the form the skill uses for non-clients, "third-party: [description]". The original stays in place, with the correction above it.